**Per-change contribution in a Claude API latency result**

The per-change contribution shows what each kept change adds to a Claude API latency result, and it takes one of two forms. Where each change was measured alone, the contribution is that change's own measured ratio, labeled as measured alone. After a search, the contribution is how the result moves when that one change is removed. No billed run is made only to fill in the report.